**The install link does nothing**

Diego, a student in a web development course, clicks a link in his browser that is supposed to install Claude Code in his editor. The editor never appears.

An install link for the Claude Code VS Code extension relies on the browser opening the editor. When the browser asks whether it may open the editor, Diego should allow it.

He can also skip the link and install from inside the editor:

1. Press `Ctrl+Shift+X` on Windows or Linux, or `Cmd+Shift+X` on Mac.
2. Search for "Claude Code".

If that search doesn't list the Claude Code extension, Diego can download the `.vsix` file for his platform from Open VSX and run **Extensions: Install from VSIX** from the Command Palette.